**Checking whether a multi-account gateway is losing reasoning**

A gateway spreads Claude Sonnet 5.5 traffic over several accounts, and you suspect that replayed `thinking` blocks are vanishing. Successful responses prove nothing: a block sent by an account that neither produced it nor is linked to its producer is discarded with no report by default. Switching `prefix_mismatch_behavior` between `"error"` and `"drop_block"` will not help either, because no history was edited. Send the preserved-thinking beta header on the Claude API or Google Cloud Vertex AI, then look for `thinking_dropped` entries whose reason is `organization_binding_mismatch`.